`WorkloadIdentityCredentials` in the Anthropic Python SDK accepts a token provider through `identity_token_provider`, alongside the federation IDs, and is passed to the client as `credentials`. The provider is a function returning the JWT-SVID (SPIFFE identity token) as a string. Because the SDK invokes it before each token exchange, the workload always presents an unexpired token for Claude API access.

```python
import os
import anthropic
from anthropic import WorkloadIdentityCredentials
from spiffe import JwtSource

jwt_source = JwtSource()


def fetch_jwt_svid() -> str:
    return jwt_source.fetch_svid(audience={"https://api.anthropic.com"}).token


client = anthropic.Anthropic(
    credentials=WorkloadIdentityCredentials(
        identity_token_provider=fetch_jwt_svid,
        federation_rule_id=os.environ["ANTHROPIC_FEDERATION_RULE_ID"],
        organization_id=os.environ["ANTHROPIC_ORGANIZATION_ID"],
        service_account_id=os.environ["ANTHROPIC_SERVICE_ACCOUNT_ID"],
        workspace_id=os.environ.get("ANTHROPIC_WORKSPACE_ID"),
    ),
)
```